**Q: I set analysis budgets and `thinking_mode` on my merchant config. Will the Agent SDK runtime in commerce-agents respect them?**

Neither applies in `merchant_agent_sdk`. Analysis there is a subagent: with `enable_analysis` on, `run-analysis` runs over the read tools in its own context, and the analysis budgets on the config do not apply to it. `thinking_mode` is not applied either; the effort is passed as `options.effort`. One more item on the same not-applied list is memory extraction, which this runtime leaves to the host: call `toolset.memory` on the toolset that `make_options` returned. All of these are differences from the repository's Messages API runtime.